**Network access from the Claude Code sandbox: two changes in 2.1.352**

When Node's `fetch` or `https` fails to reach an allowed host from inside the macOS or Linux sandbox, Claude Code 2.1.352 tells Claude to try again with `NODE_USE_ENV_PROXY=1`, and sandbox auto-allow accepts that variable as of this release. A separate need is letting a sandboxed command connect to particular ports on localhost. On macOS, that release met it with a new setting called `sandbox.network.allowLocalPorts`.